`invalid_grant` doesn't always signal a passing negative test. If a call that is supposed to work against a Keycloak realm for self-hosted Claude Managed Agents grants logs that `answer`, or logs `invalid_client`, compare the time on Keycloak with the time on the deployment's servers. A gap of 30 seconds or more breaks the setup requirement, and clock difference can be what produced the error.